An operations lead at a small agency lists the chores that eat her week: catching up on yesterday's messages, assembling Friday's numbers, watching two competitors, tidying a folder of files, and writing the standup note.

Each chore matches a common use of scheduled tasks in Claude Cowork, which run a saved prompt at a chosen cadence on any paid plan:

- **Daily briefings** summarize Slack messages, emails, or calendar events from the past 24 hours.
- **Weekly reports** compile data from Google Drive, spreadsheets, or connected tools into a formatted summary.
- **Recurring research** tracks topics, competitors, or industry news.
- **File organization** periodically sorts, cleans up, or processes files in a designated folder.
- **Team updates** produce status or standup summaries from project management tools.

If she picks a folder during manual setup, that task runs only while her computer is awake and Claude Desktop is open.